Imagine a build that an application starts after a custom tool call, replying at once with a `tool_result` marked `status: "running"`. On the Messages API that call remains open, and it closes only when `messages` contains a result for it that isn't marked running, which is its final result. A call answered this way from the very first reply is an async call, and the open period is called running. The behavior belongs to async tools, available on Claude Opus 4.8 and newer models without a beta header of its own.